Inside a manufacturing plant, the mail server presents a certificate issued by the company's own IT team. A developer there runs maintenance-scheduling agents on a self-hosted Managed Agents server and wants emails from risk detection, which reviews agent sessions and flags risky ones. The log reports:

```
the certificate is signed by an authority this host does not trust
```

The Managed Agents server doesn't trust the certificate authority, meaning the issuer that signed the mail server's certificate. Two fixes are available. One is to use a certificate from an authority that the server already trusts. The other is to set up the server to trust your own certificate authority, which suits this plant's in-house issuer. Either way, restart the server afterward. This message also appears when running the `check-mail` command.